**Q: Tools covered in the Claude in Microsoft Foundry tool integrations webinar?**

"Claude in Microsoft Foundry: Tool Integrations in Practice" covers five tools:

- tool search
- the MCP connector
- web search
- web fetch
- structured outputs

The webinar explains how each of these works on Claude in Microsoft Foundry hosted on Azure, and how to confirm that your own setup is correct. In the agent built during the session, tool search is what picks the right tool, the MCP connector is how the agent calls an external tool, and structured outputs shape the result that the agent returns.